**How does Anthropic check that a Kubernetes token is really signed by my cluster? Our JWKS is served publicly on port 8443, which I figure is fine.**

Port 8443 doesn't meet the requirement. In Workload Identity Federation for the Claude API, Anthropic validates a pod's token signature against your cluster's JWKS (its set of signing keys), and there are two supported ways to provide it. The first is a JWKS endpoint reachable from the public internet over HTTPS on port 443. The second is to fetch the JWKS from inside the cluster and register it on the federation issuer in `inline` mode. You need one of the two, so either serve the endpoint on 443 or go inline. With inline keys, you must update the issuer yourself when the cluster rotates its signing key.